**Q: I flipped on Offline access for our Linked billing app this morning. Why don't our existing customers' connections have refresh tokens yet?**

The toggle alone doesn't issue any. In the Linked billing beta on Claude Platform, turning on **Offline access** on the app's **Permissions** tab only lets the app ask for the `offline_access` scope. You also have to request it when you send each customer to approve, using this scope string:

```
billing:attribution offline_access
```

Customers who linked before you turned it on must each approve again to give you a refresh token. Send them through the same approval with those scopes, and don't unlink them first. On a new app, turning on **Offline access** before any customer links avoids this second round.